# The campaign-plan brief with and without a budget

Budget range is an optional input to the campaign-plan skill in Anthropic's Marketing plugin. Whether the user provides one changes several parts of the campaign brief that the skill tells Claude to write.

| Part of the brief | Budget provided | No budget provided |
|---|---|---|
| Overall plan | The plan includes allocation suggestions. | The plan is channel-agnostic and notes where budget allocation would matter. |
| Channel Strategy | Each channel gets a budget allocation suggestion. | That suggestion is left out. |
| Budget Allocation section | The section is included. | The section does not apply. |

The brief's structure has ten sections: Campaign Overview, Target Audience, Key Messages, Channel Strategy, Content Calendar, Content Pieces Needed, Success Metrics, Budget Allocation, Risks and Mitigations, and Next Steps. Budget Allocation, the eighth, is the one marked "if budget provided." When it appears, it breaks spending down by channel or activity and separates production costs from distribution costs. It also recommends a contingency, typically 10-15%.

Three items in Channel Strategy carry no budget condition. For every recommended channel, Claude is told to explain why it fits the audience and objective, to recommend content formats, and to estimate the effort level as low, medium, or high.

The last two sections carry no budget condition either. Risks and Mitigations lists 2-3 potential risks, such as timeline, audience mismatch, or channel underperformance, and gives a mitigation strategy for each. Next Steps covers the immediate action items that kick off the campaign, the stakeholder approvals needed, and the key decision points.